**Pausing the agent before a manual sandbox stop (self-hosted Claude Managed Agents)**

Pausing the session's own agent is the first action when you stop a sandbox by hand on a self-hosted Claude Managed Agents server. It comes before any command that kills a container or deletes a pod. The agent to pause is the one that belongs to the session, and that agent can be a coordinator. Without the pause, a new sandbox can repeat the tool call.